`claude rm` removes a session from the list, and Claude Code 2.1.323 (November 12, 2026) changed its wording to say so. Both `claude rm` and the agents view were updated to describe a session as removed from the list, not deleted. The help for `claude rm` was changed to state that the conversation is kept and that `claude --resume` lists it.